**Sometimes `wait`, sometimes a message. What decides it?**

With async tools on the Messages API, `claude-opus-5-6` handles my running jobs in two ways: it calls `wait`, or it writes to the user and stops.

**Answer:** It depends on whether Claude has anything left to do or say. The wait tool (`wait_20261101`) is for the moment when it has neither until a result arrives. Without that tool, its only choices would be checking on the work repeatedly or ending the turn with nothing to say. When it has a report or an answer for the user, it can give that and end its turn.

Handle both paths. An ended turn doesn't end the work, so keep your loop alive and send the finished result in a new `user` message.